# Choosing how long your main Claude Code conversation stays cached

To decide for yourself whether the cache behind your own turns lasts five minutes or one hour of inactivity, first make sure you run Claude Code v2.1.242 or newer. Then write the value as exactly `5m` or `1h`; a value like `30m` has no effect because only those two are recognized. You can supply it through the environment or through settings. The environment route is this variable:

```bash
export CLAUDE_CODE_PROMPT_CACHE_TTL=5m
```

The settings route is the key `promptCacheTtl`.